One number scribbled on a sticky note, 62%, is all a bike-shop developer kept from the first eval of his Claude-powered repair troubleshooter. When later prompt edits change behavior, he has no original answers to compare them with.

Eval hill-climbing (run the eval, read failures, change the codebase, rerun) saves the starting point in full under `.claude/hillclimb/<flow>/`:

```
baseline/
  results.jsonl
  summary.json
  traces/
    <id>_rep<k>.json
```

`results.jsonl` contains one JSON object per case and rep, where a rep is one repeated run of a case. `summary.json` is the per-variant header. Each file in `traces/` is a full transcript, one file per rep.

Traces are saved for every case, train and test alike. The analyzer that proposes changes is handed only the train ones, so the loop avoids tuning on the same cases it scores on.